# Knowing what is open before a call

Walking into a meeting aware of the unresolved items and each attendee's most recent words takes a single page. Claude assembles it from the last email thread with every attendee plus any attached documents, in answer to a question like "What's open with Dana before our call?" The brief is built for the next event on the calendar and comes from the meeting prep feature of Claude for Outlook. That add-in is open to Pro, Max, Team, and Enterprise plans and to third-party platform connections, with the Free plan left out.